The performance-report skill in Anthropic's marketing plugin attaches four caveats to forecasting. Short-term forecasts covering 1-3 months are more reliable than long-term ones. Any forecast built on fewer than 12 data points should be flagged as low confidence. External factors, including market shifts, competitive moves and economic changes, can invalidate trend-based forecasts. Forecasts should always be presented as ranges, not exact numbers.